**Q: If I turn off desktop usage reporting now, does every user's app stop this second? And what happens to numbers still sitting on their laptops?**

Not instantly. After you turn off **Report desktop usage to this organization** (Enterprise Admin Console, **Organization settings > Desktop 3P > Telemetry & updates**), each user's Claude Desktop app stops reporting at its next configuration check, which runs every 10 minutes by default. At that point the app throws away any session and token counts it hasn't sent yet. The same switch also covers Claude Code outside Claude Desktop: with it off, Anthropic no longer records when Claude Code in a terminal, IDE, or script downloads your organization's settings. Counts and records stored earlier are not deleted.